A benchmarking harness for a logistics startup is meant to run the same routing questions against every Claude model. Its author, used to other paginated APIs, loops over the `.data` attribute of the list result and has begun sketching code to fetch further pages.

That paging code is unnecessary. In the Python SDK, `client.models.list()` calls the Claude Models API and returns a page object that auto-paginates: iterating the object directly goes through all models. The harness should not use `.data`.

```python
for m in client.models.list():
    print(m.id, m.display_name)
```

A comprehension works the same way, for example `[m.id for m in client.models.list()]` to gather the IDs. Each `m` is a model object whose fields are typed attributes read with dot notation, so the harness can record `m.max_input_tokens` and `m.max_tokens` beside its results.